The MCP Tool Annotations Interest Group has two initial facilitators under its charter of 2026-04-20. They are Sam Morrow of GitHub (GitHub handle @SamMorrowDrums) and Robert Reichel of OpenAI (GitHub handle @rreichel3), each with a term listed as "Initial". On Discord, this Model Context Protocol (MCP) community group uses the channel #tool-annotations-ig.